**Q: I keep seeing "event", "matcher" and "handler" in Claude Code hook configs. How do they fit together?**

They are the three nesting levels of a hook definition, which you write in a JSON settings file. The hook event is the lifecycle point to respond to, such as `PreToolUse` or `Stop`. Under it goes a matcher group, the filter that decides when the hook fires, such as "for the Bash tool". Each group holds one or more hook handlers, which are what runs on a match: a shell command, HTTP endpoint, MCP tool, prompt, or agent.

```json
{
  "hooks": {
    "PostToolUse": [
      {
        "matcher": "Edit|Write",
        "hooks": [
          {
            "type": "command",
            "command": "/path/to/lint-check.sh"
          }
        ]
      }
    ]
  }
}
```

Here `PostToolUse` is the event, the object with `"matcher": "Edit|Write"` is the matcher group, and the lint command is the handler.